Bracket notation is how the Claude Enterprise Analytics API accepts list parameters. The parameter name ends in square brackets, as in `products[]`, and it appears once in the query string for every value you want to pass. A request covering both chat and Claude Code therefore names `products[]` twice:

```
products[]=chat&products[]=claude_code
```

Each additional value means one more repetition of the same bracketed parameter name.